Amara's notes server speaks the Model Context Protocol (MCP), and reading the "my drafts" resource returns different text depending on who is signed in. A multi-tenant API gateway now sits in front of it, and she must keep it from handing one person's stored drafts to the next caller.

She marks those results with `cacheScope: "private"`, defined in MCP proposal SEP-2549 (created 2026-04-09, Final). The `cacheScope` field says who may cache a response, and `"private"` means that the response contains user-specific data. Only the requesting user's client MAY cache it, and shared caches such as multi-tenant API gateways MUST NOT serve it to a different user. The value fits `resources/read` results that depend on the authenticated user, like her drafts, and also filtered list results that vary per user. SEP-2549 preserves the design as accepted, so Amara verifies the rule against the current MCP specification.